To learn whether an AI vendor has bound its subprocessors to the promises it made to a customer, a reviewer can search the contract for telltale wording. "Back-to-back terms" and "equivalent obligations" are two short examples. Longer ones are "flow-down of data commitments," "subprocessor obligations no less protective than," and "Provider shall ensure that its subprocessors are bound by." These five phrases make up the search list for flow-down language in `vendor-ai-review`, a skill in Anthropic's claude-for-legal GitHub repository.